`1p` and `any` are two of the three values of the `deploymentMode` key, which Claude Desktop 4.16336.0 or later reads from a managed source such as an MDM profile. With `1p`, the app always runs as standard Claude Desktop, where users sign in to claude.ai, and it ignores inference provider and bootstrap keys. Setting `any` is the same as leaving the key unset. Where users can switch between standard mode and third-party inference, the two modes share some data on the device.